# Timeline: one matter's legal hold in the litigation-legal plugin

This timeline follows a single matter through the litigation-legal plugin in Anthropic's claude-for-legal repository. A legal hold is the notice that tells custodians to preserve material relevant to a dispute, and each matter's hold is tracked in `legal_hold` fields in the matter log, `_log.yaml`.

**1. Intake.** The matter is opened with the `/matter-intake` skill. If its log row shows `legal_hold.issued == false`, intake finishes with an offer to run `/legal-hold --issue`.

**2. A gap stays visible.** Should the matter be active litigation with no hold in place, the `portfolio-status` skill raises the flag "Hold not issued on active litigation." Clearing that flag is the job of the `legal-hold` skill.

**3. Scope is settled.** During `/legal-hold --issue`, the skill suggests a scope based on the matter context, and the user must confirm it. The skill does not decide alone, since a scope drawn too wide burdens operations and one drawn too tight creates spoliation risk.

**4. The notice goes out.** The skill drafts the notice as `legal-hold-v1.docx`. It does not send it; the user emails it following house convention. Direct sending through a Gmail/O365 MCP, after user review, is described only as a future possibility.

**5. Release.** Usually at matter close, `/legal-hold --release` drafts a release notice and sets the release date in the log:

```yaml
released: [YYYY-MM-DD]
```

**6. The report records it.** The portfolio-wide report produced by `/legal-hold --status` finishes with a section titled "Recently released", which lists the last 5 released holds and their dates. The matter appears there while its release is among the five most recent.